**Create User Profile (Claude API)**

Create User Profile is the Claude API endpoint at `POST /v1/user_profiles`. A platform, meaning a business that builds on the API and serves its own customers, calls it to register one end customer. The response is a user profile object with an `id` field, for example `uprof_011CZkZCu8hGbp5mYRQgUmz9`. The platform then sends that ID on the requests it makes for that customer.

```json
{
  "id": "uprof_011CZkZCu8hGbp5mYRQgUmz9",
  "type": "user_profile"
}
```

This excerpt shows two of the response fields.